Years ago, a product designer at a travel agency wrote a walking tour that sold well, and it survives only as a Word file. Each time a new client asks for something similar, he rebuilds the itinerary by hand.

The offer-to-template skill in the itinovo CRM plugin, found in the Claude marketplace, is meant for such material. The plugin lets users work on itinovo, a CRM for travel agencies, tour operators and DMCs, by talking to Claude. According to the listing, the skill turns an offer the agency sold before into a reusable itinovo template, laid out day by day with its services.

The starting point can be a quote in Word or PDF or an old programme. The programme of a tour operator the agency works with is also accepted. His Word file counts as a previously sold quote.